Felix, a student learning web development, notices the words "with low effort" at the top of his Claude Code session. He can't recall where they came from and wants to know how to see whether a change of his has registered.

That text in the session header is the effort level, the setting that trades token spend against capability. The level displayed there has one of two origins: an effort setting Felix made, or the default of the model he is using.

After he picks another level, for example with `/effort medium`, the footer shows the new level for a short time as well. The footer is no proof that the running turn has switched, though, because Claude might still be working at the old level. In a terminal session, the next message he sends after `/effort` confirms the change runs at the new level.